A root `.env` file may not supply everything a Zoom Team Chat server needs if credentials have been divided by mode. For that situation, the partner-built Zoom plugin's Team Chat runbook advises checking which env files the running server really loads, rather than trusting the root file. The two it lists under "Confirm Runtime Env Loading" are `project/team-chat-api/.env` and `project/chatbot-api/.env`.